**Q: What CSP should a custom Claude eval or hillclimb HTML page use? And why did my images vanish after I added one?**

For a page written in addition to the hillclimb builder's `report.html`, put this Content Security Policy (the browser's rule set for what a page may load) in a meta tag:

```html
<meta http-equiv="Content-Security-Policy"
      content="default-src 'none'; script-src 'unsafe-inline'; style-src 'unsafe-inline'; img-src data:">
```

Its purpose is to stop anything embedded in the page from loading resources over the network. Inline scripts and inline styles are permitted, and `default-src 'none'` blocks other kinds of load.

As for the missing images, `img-src data:` admits only `data:` URIs. Have your build script inline each image as a `data:` URI and it will display.